# Code review: "Prepare the repository for Claude Tag"

The pull request adds these files so that sessions started by tagging `@Claude` in Slack follow the team's Claude Code setup:

```text
CLAUDE.md
.claude/rules/testing.md
.claude/skills/
.claude/settings.json   (defines a hook)
.mcp.json               (lists an MCP server)
```

**General comment.** Committing the configuration is the right approach. A Claude Tag session behaves like a Claude Code on the web session: it works from a fresh clone, not from files on a developer's machine, and checked-in `CLAUDE.md` files and skills apply just as they do on the web.

**`CLAUDE.md`, `.claude/rules/testing.md`, `.claude/skills/`.** Approved. When the clone completes, Claude Tag loads `CLAUDE.md`, `.claude/CLAUDE.md`, `.claude/rules/*.md` and the skills in `.claude/skills/`.

**`.claude/settings.json`.** The description says that this hook will run in Slack sessions. It won't, because hooks in the repository's `.claude/settings.json` don't run in a Claude Tag session. Please correct the description.

**`.mcp.json`.** Claude Tag doesn't load MCP servers from this file, even when it is checked in. Sessions reach external services through the connections that an admin set for the channel, each holding the credentials for its service. This service needs a request to an admin.

**Dependency installation.** The description also proposes asking an admin to install this project's dependencies through the setup script. That script is set on the environment that the channel's sessions run on, and what it installs is in place at the start of each session in the channel, whichever repository the task concerns. Setup that belongs to one repository goes in `CLAUDE.md` install steps, so please add them in this pull request.